**Our Activity Feed shows no Access Transparency events for yesterday. That proves nobody at Anthropic touched our data, correct?**

An empty feed doesn't prove that, for two reasons.

The first is timing. An Access Transparency event arrives in your Activity Feed within 2 business days of the access that it records, so an event for yesterday could still be on its way.

The second is scope. Access Transparency is a record, provided through the Compliance API, of access to your data by Anthropic personnel, and it's limited to what the feature covers. On Claude Platform (the Claude API, set up in the Claude Console), it has no record for data in customer-owned storage, the bucket in your own cloud account that Enterprise Frontier Safeguards (EFS, in beta) requires.